An inspectable mechanism is one that lets a developer see why a variant won on an eval. Examples include an artifact that the variant wrote and reused, or a tool-call trace. When hill-climbing a Claude-powered app, an eval with this property is preferable to one that yields only a black-box delta, because such a delta cannot be attributed to a cause and may not generalize.